`"enabled"`, the thinking type for deprecated extended thinking, draws a 400 error from Claude models that don't support the setting. Those models don't need the `interleaved-thinking-2025-05-14` beta, and it has no effect on them, because their adaptive thinking interleaves (thinks between tool calls) with no beta. Extended thinking works the other way around. On a model such as Claude Opus 4.5, an `"enabled"` request includes thinking between tool calls only when it sends that beta.